**`disallowed_tools` for the service directory**

`disallowed_tools` on a `ClaudeAgentOptions` object (Claude Agent SDK for Python) is where the Claude Cookbook's scheduled repository reviewer blocks the Read tool on its service directory, the folder that holds the env and session files. The rule is set only when the `service_dir` parameter is passed, and the notebook's own calls leave it unset. The reviewer's `PreToolUse` hook, `deny_reads_outside_repo`, already denies these reads, so the rule serves as a second, independent layer.

```python
if service_dir is not None:
    options.disallowed_tools = [f"Read(/{service_dir}/**)"]
```